# How to Draft a Blind Teaser with the Investment Banking Plugin

This procedure uses the `teaser` skill from the Investment Banking plugin in Anthropic's anthropics/financial-services repository. The skill produces an anonymous one-page profile of a company in a sell-side M&A process.

**Start the skill.** It triggers on any of five phrases: "teaser", "blind teaser", "anonymous profile", "one-pager for process", or "draft teaser for sell-side". The plugin also lists a command for the same document:

```
/teaser [company]
```

**Step 1: Supply the inputs.** Have the following ready:

- a company description covering what the company does and how it makes money
- the sector or industry
- key financial metrics: revenue, EBITDA (earnings before interest, taxes, depreciation and amortization), growth rate and margins
- the geographic footprint
- three to five key selling points
- a decision on what to anonymize and what to disclose
- the target buyer audience, which is strategic, financial, or both

**Step 2: Build the structure.** The skill arranges the material on one professionally formatted page.

**Step 3: Run the anonymization check.** This pass makes sure the draft doesn't inadvertently identify the company.

**Step 4: Collect the output.** The deliverables are a one-page Word document (.docx) with clean formatting and a PDF version for distribution. A PowerPoint version on a single slide is optional.

**Before and during distribution.** The skill says to always have the client and legal review the teaser before it goes out. Record who receives it, since that list becomes the outreach log for the process.